# Four wrong assumptions about a Docker Compose MCP tunnel in Claude Enterprise

A tunnel stack for Claude Enterprise consists of a setup component, a proxy (`mcp-proxy`) that routes to your MCP servers, and a tunnel client. Each assumption below leads to a deployment mistake.

**"Setup will catch a typo in the domain."** The setup component can't detect a wrong tunnel domain. The safeguard is a person: an Owner opens the tunnel's page in claude.ai and compares its ID and domain with the values in `.env`, or in `values.yaml` when the install uses Helm.

**"Publishing the proxy's port is harmless, because it checks who is calling."** `mcp-proxy` doesn't authenticate callers, so a process that reaches the proxy also reaches the MCP servers. Add no `ports` entries to the Compose file, attach no other containers to the Docker network that Compose creates, and restrict who can run processes on the host.

**"A forward proxy needs the usual trio of variables."** One variable is enough. The setup component and the tunnel client take the address from `HTTPS_PROXY`, and despite the variable's name the address starts with `http://`. `HTTP_PROXY` must not be set. `NO_PROXY` is unnecessary, because only connections to Anthropic go through the forward proxy. Where the forward proxy demands credentials, a rule that admits the stack without them is the preferred arrangement.

**"The client and the proxy stop and restart independently."** The reference Compose file links them in the `tunnel-client` service:

```yaml
    depends_on:
      mcp-proxy: {condition: service_started, restart: true}
```

With this entry, the client is stopped ahead of the proxy and is restarted together with it.